Anthropic's guidance on using Claude for legal work covers two things: a description of Anthropic's products and Anthropic's perspective on publicly available legal authorities. Both are current as of June 2026. The guidance is not legal advice. It leaves to a reader's own counsel the question of whether a given Claude configuration meets that reader's confidentiality, privilege or regulatory obligations, since the answer depends on jurisdiction, clients and matters.